Picture an agent on the Claude API whose history reads: user question, `assistant` tool call, tool result, `assistant` answer. Ending the older portion right after the tool call leaves that call unanswered, and the compaction request fails with a rejection. Moving the boundary before the call, or past its result, keeps the pair together and avoids the problem. This is the placement rule for the cut in keep-tail compaction (beta header `compact-2026-09-04`), which sends only older messages for summarizing and keeps the rest word for word.